**Does `compact_before_next_turn` interrupt the tool calls Claude just asked for?**

It doesn't. In the Anthropic Ruby SDK's beta tool runner, used with the `compact-2026-09-04` beta, `#compact_before_next_turn` only schedules the compaction. The current turn finishes first, tool calls included, and a turn that stopped with `pause_turn` is resumed and completed before anything else happens.

Only then does the runner request a summary, replace its messages with the compaction response that the API returns, and carry on with the loop. One fallback is worth knowing: when the API returns no summary, the runner prints a warning and leaves the messages exactly as they were.